**Can I dedupe session events the first time I see their ID?**

*I keep a set of event IDs for my Claude Managed Agents (beta) client in Python and add each one on arrival. I also treat any `user.tool_confirmation` as final. Anything wrong with that?*

Both habits need tightening. Anthropic's reference tool loop (Python 3.11+, `anthropic` 2.19.0+) does deduplicate by `event.id`, but adds an ID to the set only once the event carries `processed_at`. A `user.tool_confirmation`, the event that allows or denies a tool call, is skipped entirely while it lacks `processed_at`. At that point it is merely queued, and the server can still drop it.

```python
seen = set()

def track(event) -> None:
    if event.id in seen:
        return
    if event.processed_at:
        seen.add(event.id)
    elif event.type == "user.tool_confirmation":
        return
    # handle the event
```

Other unprocessed event types fall through and are handled, without being marked as seen.